**When our queue is full, I'd like to answer Anthropic's organization webhook with a 503 so that it comes back later. Good plan?**

It's risky. For organization webhooks, in beta on the Claude API, a `503` is simply a failed attempt, like every response outside the `2xx` range and like silence past the 5-second limit. Anthropic retries a failed delivery just a few times, over the next few minutes. If your queue is still full when the last attempt arrives, Anthropic drops the event without telling you.

Even a brief period of refusing or missing deliveries can therefore lose events, and deliveries that keep failing lead Anthropic to disable the endpoint. Return a `2xx` within 5 seconds and handle the slow part afterward. After any outage, catch up by checking the resources that the events describe.